The `rfq-to-quote` chain in Anthropic's Claude for Manufacturing plugin assigns each of its metrics to named member skills. Quote turnaround has two joint owners, `customer-inquiry-intake` and `quote-build`. Hit rate belongs to `quote-build` alone, as does the unbid book. The skill warns that letting an inquiry go quiet is how a request for quote (RFQ) joins the unbid book, and it marks unanswered inquiries as stale for visibility without cancelling or declining them.